To request Claude Opus 4.7 on the Claude API, no date is needed in the model ID: the string is `claude-opus-4-7`. The same holds for Claude Opus 4.8 (`claude-opus-4-8`), Claude Opus 4.6 (`claude-opus-4-6`) and Claude Sonnet 4.6 (`claude-sonnet-4-6`). Each of these consists of a name followed by version numbers. This pattern began with the Claude 4.6 generation and is called the dateless format:

```text
claude-{name}-{major}[-{minor}]
```